**Design note: subscription handling in an MCP server over stdio**

This note covers a Model Context Protocol (MCP) server that follows the 2026-07-28 specification, runs over stdio, and serves several `subscriptions/listen` subscriptions at once. A subscription is the client's request to be notified of changes.

**Ordering.** Stdio gives every subscription the same channel. The requirement that `notifications/subscriptions/acknowledged` comes first holds per subscription ID, not per channel. The server therefore holds back notifications only for the subscription that is awaiting acknowledgment, while traffic for other subscriptions MAY go out ahead of it.

**Acknowledgment content.** The honored notification types go in `params.notifications`:

```json
{
  "jsonrpc": "2.0",
  "method": "notifications/subscriptions/acknowledged",
  "params": {
    "_meta": {
      "io.modelcontextprotocol/subscriptionId": "listen-1"
    },
    "notifications": {
      "toolsListChanged": true,
      "resourceSubscriptions": ["file:///project/config.json"]
    }
  }
}
```

**Resource events.** The server treats two events separately. A change to the list of readable resources maps to `notifications/resources/list_changed`, for clients that opted in with `resourcesListChanged`. A change to one particular resource maps to `notifications/resources/updated`, for clients that opted in to it with `resourceSubscriptions`, and tells them a fresh read may be needed.

**Message shapes.**

| Method | `params` | Type |
|---|---|---|
| `notifications/prompts/list_changed` | optional | `NotificationParams` |
| `notifications/resources/list_changed` | optional | `NotificationParams` |
| `notifications/resources/updated` | required | `ResourceUpdatedNotificationParams` |
| `notifications/subscriptions/acknowledged` | required | `SubscriptionsAcknowledgedNotificationParams` |

The server's serializer rejects a resource update or an acknowledgment that is built without `params`.